`client.beta.agents.create()` in the Python SDK creates a Claude Managed Agents agent, and its `skills` argument takes a list of dictionaries, one for each skill to attach. Skills are reusable resources that give the agent domain expertise. This call attaches the pre-built Anthropic skill `xlsx` and one custom skill from the Skills API:

```python
agent = client.beta.agents.create(
    name="Financial Agent",
    model="claude-opus-5-6",
    system="You are a financial analysis agent.",
    skills=[
        {"type": "anthropic", "skill_id": "xlsx"},
        {"type": "custom", "skill_id": "skill_abc123", "version": "latest"},
    ]
)
```